**How do I switch on the short-lived server-side conversation feature? Is opting in once, on the opening request, enough?**

Once isn't enough. The feature is message threads, a beta on the Claude Messages API, and every threaded request needs two things: the beta `message-threads-2026-08-12` and a `thread` field. That applies to the create request that opens the thread and to each continue request after it. With an SDK's ordinary `create` call the beta goes in `betas`; with cURL the same value goes in the `anthropic-beta` header. In Python:

```python
first = client.beta.messages.create(
    model="claude-opus-5-6", max_tokens=16000,
    messages=[{"role": "user", "content": "Plan my release checklist."}],
    thread={"type": "create"},
    betas=["message-threads-2026-08-12"],
)
second = client.beta.messages.create(
    model="claude-opus-5-6", max_tokens=16000,
    messages=[{"role": "user", "content": "Shorten it."}],
    thread={"type": "continue", "previous_message_id": first.id},
    betas=["message-threads-2026-08-12"],
)
```